**`@anthropic-ai/claude-agent-sdk@0.2`**

This install target pins the TypeScript Agent SDK by major and minor version to 0.2.x, the last line that includes the V2 session interface:

```bash
npm install @anthropic-ai/claude-agent-sdk@0.2
```

The package went from 0.2.x straight to 0.3.142, the release that removed V2. The `@0.2` pin and the removal version therefore describe a single boundary. V2 itself is no longer supported.